Ten seconds is enough life for a Zoom Video SDK join token when the server creates it immediately before the user joins. For security, the Zoom plugin for Claude (anthropics/knowledge-work-plugins) recommends computing the expiry claim as `exp = Math.floor(Date.now() / 1000) + 10` and the issued-at claim as `iat = Math.floor(Date.now() / 1000) - 7200`, which lies 2 hours back. Its Video SDK authorization reference presents this approach under the name Short-Lived Tokens.